An "Also call advisor" list inside Anthropic's Haiku coding block names three further moments for a Claude Haiku 4.5 executor to use the beta advisor tool: when it believes the task is complete, when it is stuck (errors recurring, approach not converging, results that don't fit), and when it is considering a change of approach. The completion consult has a precondition. The executor should first write the file, save the result, or commit the change, because the call takes time and only a durable result persists if the session ends meanwhile.